The same speaker constant behaves two ways in a PHP bedtime-story generator. On one line it crashes the request; on another it runs fine while the static analyzer complains. The developer wants a single rule covering both.

The rule is to write the role as a string. In Claude's PHP SDK for API version `2026-10-21`, `withRole()` accepts only the string, so passing a `Role` enum case makes PHP throw a `TypeError` at runtime. A `Role` case used as `'role'` in a message array still works, but PHPStan now reports it.

```php
$message = ['role' => 'user', 'content' => 'Hello, Claude'];
```

Switching a message to a different speaker takes another route. Each role has its own class, so a turn that should belong to the assistant is created through `AssistantMessageParam::with()`, and a user turn through `UserMessageParam::with('Hello, Claude')`.